Pressure-testing an idea from the viewpoint of a different executive role is one way a CTO can put an AI tool to personal use. Joel Hron, chief technology officer at Thomson Reuters, does this by taking on the perspective of a CFO or strategy officer, Anthropic reported in an article dated July 8, 2026. The product he relies on for that exercise is Claude Cowork.